`skill/scripts/` is the directory of scripts inside the Claude Code skill of Anthropic's single agent loop kit. Under the rules for changes in the kit's CLAUDE.md, these scripts stay dependency-free. The reason given is that the skill gets copied into other repositories on its own, without the rest of the kit coming along. A change that added a dependency to a script in this directory would break the rule.